**Q: Does a workspace spend limit catch every dollar spent in that workspace?**

Not always. On Claude Platform, a workspace spend limit is the final backstop on spend across a whole workspace, but there is an exception for the Default Workspace: a limit set there can miss some usage, and Managed Agents sessions are one example. The organization's spend limit does cover that usage.

If your agents run as Managed Agents sessions in the Default Workspace, then, rely on the organization's limit for that spend and don't assume the workspace limit sees it. Keep in mind what a workspace limit is for as well. It caps the damage when spend gets away from you, and it does nothing to make an individual task cheaper.